Ten minutes before a client demo, a wedding planning startup ships a seating-chart feature with a brand-new JSON layout. The first chart from Claude Haiku 5.5 takes visibly longer than anything else in the app, while the next ones arrive quickly. The founder suspects the venue's Wi-Fi.

The delay comes from how structured outputs work on the Claude API. On Claude Mythos Preview and models numbered 5.5 or lower, each JSON schema is compiled into a grammar, and the first request that uses a specific schema waits while that compilation runs. The compiled grammar is then cached for 24 hours from last use, which explains the faster follow-ups. Knowing this, the team can send one request with the seating schema ahead of the demo, so the compilation latency falls on that request rather than on the one the client watches.